Marguerite handles fundraising for an animal shelter that pays for search ads. Her board wants to know what people typed before they saw an ad, and whether the money spent is coming back.

She can get at these questions with Windsor.ai Ads and Marketing Data, a plugin in the Claude marketplace that analyzes ad platforms such as Google Ads and Microsoft Ads through Windsor.ai. The plugin reports on campaigns, keywords, search terms, quality score, impression share and ROAS, which stands for return on ad spend.

Two of those items match the board's questions directly. Search terms are the words that people typed, and ROAS compares what the ads brought in with what they cost. Marguerite installs the plugin from https://claude.com/marketplace/plugins/windsor-ai and runs the reports in Claude, Cowork or Claude Code.